**Building the second request in a Claude tool exchange (Python)**

Once your code has run the tools that Claude asked for, the next Messages API request extends the history by two entries. Put the earlier `response.content` in an `assistant` message without editing it, because its `tool_use` blocks and any `thinking` blocks must go back as they came. Follow it with a `user` message that answers each call and copies the call's `id` into `tool_use_id`. Those answers are `tool_result` blocks, one per call.

```python
messages = [
    {"role": "user", "content": "What's the weather in San Francisco?"},
    {"role": "assistant", "content": response.content},
    {"role": "user", "content": [{
        "type": "tool_result",
        "tool_use_id": "toolu_01A09q90qw90lq917835lq9",
        "content": "15 degrees",
    }]},
]
```